**Project folders in Chat**

Project folders are read-only in the Chat conversations of Claude Desktop on third-party (3P). Claude doesn't write to those folders from a chat. Files that Claude creates during the conversation go to `outputs/`, the scratch space in the conversation's working directory. The project's memory is treated differently, since a Chat conversation inside a project can read and update it.